**Long sessions fail behind a company gateway**

A market-research firm routes all model traffic through its own gateway, which rejects request types that it doesn't recognize. Its agents work for hours on each study. The firm is upgrading self-hosted Claude Managed Agents from 0.17.0 to 0.20.0 and wants those long runs to survive.

The risk applies to any upgrade from 0.17.0 or earlier where a model gateway, proxy, or inference provider turns away compaction requests. Without a settings change, long sessions fail.

The setting to use is `compaction.summary_triggers`. Under it, the team lists each model ID together with a token count equal to 60% of that model's context window. As arithmetic, a window of 200,000 tokens would call for 120,000. Since the figure depends on the window, the team works it out for every model ID separately.